A folk musician releasing her first album wants the right listeners to find her Mastodon posts. A friend suggests stuffing every post with tags and harvesting lists of accounts to target, which she would rather not do.

Mastodon Posts Skills - Automations.app, a Claude marketplace plugin made by Automations.app, includes a skill for this called `mastodon-hashtag-discovery-plan`. Its listing says it chooses a small, audience-relevant hashtag set and plans ethical organic discovery, meaning being found without paid promotion. Three practices are ruled out in that description: scraping accounts, manufacturing trends and overclaiming fediverse reach. The fediverse is the network of servers that Mastodon belongs to. A small set of relevant tags takes the place of her friend's tag stuffing, and the plan leaves out the account harvesting, since the skill works without scraping accounts.